**I turned on Keep computer awake, shut my laptop, and went to bed. I assumed my overnight Claude Code Desktop task would run on time, but it was skipped. Why?**

Closing the lid put the laptop to sleep. **Keep computer awake**, found in **Settings > Desktop app** or **Settings > This computer > System**, prevents idle-sleep only, and a closed lid still sends the machine to sleep.

A local scheduled task runs only when two conditions hold: the Claude Code Desktop app is running and the computer is awake. If the computer sleeps through the scheduled time, that run is skipped. Leave the lid open and the app running overnight, or create a cloud scheduled task, which runs even when your computer is off.